**Q: If I pin Claude Haiku 4.5 traffic to one geographic region on Amazon Bedrock, do I pay the same as before?**

You pay 10 percent more than on a global endpoint. Amazon Bedrock has offered two kinds of endpoint starting with Claude Sonnet 4.5, Claude Haiku 4.5, and Claude Opus 4.5. A regional endpoint guarantees that data is routed through specific geographic regions, and that guarantee comes with the 10 percent premium. A global endpoint routes requests dynamically for maximum availability and is the baseline that the premium is measured against.

In practice, usage that costs $200 through a global endpoint costs $220 through a regional one. Pick global when availability is the priority, and pick regional when you want guaranteed routing through a particular region.